**Matching each kind of traffic to a defense**

Redirects, form submissions, link clicks and requests that a page starts by itself are visible only to the driver that runs the browser, so request interception goes in the driver. What no URL check can see falls to container egress rules. That leaves `navigate` URLs for the URL policy of the SDK browser toolset (beta; `url_policy` in Python, `urlPolicy` in TypeScript). You are responsible for its production readiness, including distrust of addresses taken from pages, which attackers can choose.